**Class, instance, or some property of it?**

*For the tool runner's `tools` list, do I pass the driver class, an object made from it, or an attribute on that object?*

Pass the instance itself. With the browser toolset (beta in Anthropic's Python and TypeScript SDKs), the driver object that operates the browser is the `tools` entry. Here `browser` is an instance of your provider's driver class and `client` is the SDK client. In Python:

```python
runner = client.beta.messages.tool_runner(
    model="claude-opus-5-6",
    max_tokens=1024,
    tools=[browser],
    messages=[{"role": "user", "content": "Open example.com and summarize the page."}],
)
```

In TypeScript:

```typescript
const runner = client.beta.messages.toolRunner({
  model: "claude-opus-5-6",
  max_tokens: 1024,
  tools: [browser],
  messages: [{ role: "user", content: "Open example.com and summarize the page." }]
});
```

Note the method names: `tool_runner` in Python, `toolRunner` in TypeScript.